**Every Claude Managed Agents example in Java uses a variable called `client` that nobody declares. Where does it come from?**

It comes from `AnthropicOkHttpClient`, a class in the Anthropic Java SDK (`com.anthropic:anthropic-java`). One import and one line produce it:

```java
import com.anthropic.client.okhttp.AnthropicOkHttpClient;

var client = AnthropicOkHttpClient.fromEnv();
```

Notice that `fromEnv()` takes no key argument here. This default looks up credentials in the environment: the `ANTHROPIC_API_KEY` variable, the `ANTHROPIC_AUTH_TOKEN` variable, or a profile from `ant auth login`. Your secret therefore never appears in the Java file. With `client` declared, the beta Managed Agents calls such as `client.beta().agents().create` and `client.beta().environments().create` are made on it.